**Reviewing an SDK upgrade. What changes for the TypeScript tool runner at `@anthropic-ai/sdk` 0.121.0?**

Two behaviors of Claude's beta tool runner (`client.beta.messages.toolRunner`) hinge on that version. First, releases before 0.121.0 execute a turn's tools even when the turn ended with a `stop_reason` other than `tool_use` or `pause_turn`. A call cut off by `max_tokens` can therefore reach your `run` function unless your loop stops first. Second, from 0.121.0 the runner resumes `pause_turn` by itself. Keep the per-turn check in your streaming loop after upgrading: call `finalMessage()`, stop when a turn carrying a tool call ends on anything but `tool_use` or `pause_turn`, and stop on `refusal` or `schema_enforcement_failed`. Zod validation can't stand in for this check, because truncated input may pass the schema.